A manufacturer's developer is about to switch on a pipeline that copies Claude security sign-off records into a data warehouse. The launch checklist covers keys and alerts, but nobody has spoken to the admins whose names are behind the records.

That conversation comes before collection. A sign-off in Security posture, the claude.ai page that compares settings with Anthropic's recommended controls, is an attestation, and the Compliance API exposes who made it. Activity Feed activities caused by a person record the user ID, the email address at the time, and the request's IP address and user agent. The Security posture endpoint's `attested_by` field, where returned, gives the attester's user ID.

These values are personal data, and the copies you collect outlive the person's membership in the organization. Tell the people who attest before you collect this data, so the notice goes out ahead of the pipeline's first run.